**How do I tell the Memory MCP server which file to use with Claude?**

Set the `MEMORY_FILE_PATH` environment variable in the server's `env` object. It gives the path of the memory `.jsonl` file. Memory is the Model Context Protocol (MCP) reference server that provides persistent memory based on a knowledge graph, and its entry goes under `mcpServers` in your configuration for Claude:

```json
{
  "mcpServers": {
    "memory": {
      "command": "npx",
      "args": ["-y", "@modelcontextprotocol/server-memory@2.2.2"],
      "env": {
        "MEMORY_FILE_PATH": "/path/to/memory.jsonl"
      }
    }
  }
}
```

Replace `/path/to/memory.jsonl` with your own path. The path belongs in `env`, while `args` holds `-y` and the pinned package name. Keep the version exact, check npm for the current one, and update it when a security fix is released.